A wedding-planning app clears its "needs your decision" list whenever the agent becomes active again. A couple types a quick question in chat, and their unconfirmed venue and caterer bookings vanish from the screen.

The app misreads the status change. With async tools in Claude Managed Agents (beta, header `managed-agents-2026-04-01`), a thread leaves `requires_action` for `running` when you answer the last call waiting on you, but it can leave earlier. Any of these can trigger the move while other calls remain unanswered: a single answer, an accepted message, a message from inside the session, or an update that removes a waiting call's tool.

The thread may then drop back to idle without the agent responding at all. Keep each booking listed until its own call is resolved, and don't take `running` as proof that nothing waits.